**Making call prep run to your standards**

A seller who has refined a prep sheet during a Claude Cowork task can keep those standards for future calls. Two routes are open, and a few minutes of conversation with Claude is enough. The user can ask Claude to make the work done so far in the task into a new skill, or ask it to apply their feedback to the existing plugin skill. In the Sales plugin, the skill to edit is /call-prep.